Elena writes alerting rules for an insurance software vendor. When Claude API trace delivery is switched off, she wants a page to go out only if the system did it, and no page if a colleague did it on purpose.

The Claude API's beta Telemetry Destinations give her the distinction. When a telemetry destination, an OpenTelemetry destination registered for an organization, is disabled, its state carries a `reason`, described by `BetaTelemetryDestinationDisabledReason`. The reason is `caller` when a caller disabled the destination. When the API disabled it automatically, the reason is one of three: `sustained_failure`, `invalid_address` or `redirect`. Elena's rule can ignore `caller` and fire on the other three, with the reason in the alert text so that the responder knows why the API acted.